**Q: What does single sign-on have to do with MCP tunnels? I thought tunnel security was all certificates and firewalls.**

SSO protects the administrative side. For MCP tunnels on Claude Platform, currently a research preview, three kinds of objects are managed in the Claude Console: tunnels, federation rules and service accounts. Admins in your organization can change them there. When you enable SSO for the organization, your identity provider's session controls are enforced on those admins.

Enabling it is one of the recommended hardening practices, alongside measures such as rotating the server certificate and limiting the stack's network reach.